**Q:** I figured the Zoom RTMS sample rate options are numbered from 1, so 1 would be the lowest rate, 8000 Hz. Have I got that right?

**A:** No, the `AUDIO_SAMPLE_RATE` enum starts at 0, so value 1 means 16000 Hz. The RTMS data types reference in the Zoom plugin for Claude (anthropics/knowledge-work-plugins) defines four rates:

- 0 `SR_8K`: 8000 Hz
- 1 `SR_16K`: 16000 Hz
- 2 `SR_32K`: 32000 Hz
- 3 `SR_48K`: 48000 Hz

For 8000 Hz, the value is 0. Here 0 is a real rate and not an `UNDEFINED` placeholder as it is in enums such as `MEDIA_PAYLOAD_TYPE`. The highest rate, 48000 Hz, has the value 3.